The validation dossier is the second output of a Binder Gauntlet run, alongside the panel of miniprotein binder designs that Anthropic's Claude Code skill produces. It has four parts: the same screen run on known binders and non-binders of the target, a developability profile of every design shown against reference proteins, the candidates set aside with the reasons, and a list of what was not checked. The guide says every number can be traced to the program that produced it, after which the shortlist can go to the people who will express and assay it.